Writing a diligence brief requires knowing how often and in what format the business wants it, who leads the deal and on what timeline, and what the findings currently are. In Anthropic's corporate-legal plugin from the claude-for-legal repository, those inputs come from three places: the Deal team briefing section of `~/.claude/plugins/config/claude-for-legal/corporate-legal/CLAUDE.md`, the deal's `deals/[code]/deal-context.md` file in that same config folder, and the output of the diligence-issue-extraction skill. The skill that instructs Claude to load all three is deal-team-summary.